Yesterday a consumer stocks analyst told the desk that a company's results were good for the shares, and the shares fell. Today she is tempted to write about something else and hope nobody remembers. The morning-note skill, which drafts pre-market notes in the earnings-reviewer plugin of Anthropic's anthropics/financial-services repository, advises the opposite. One of its Important Notes reads: "If you're wrong, own it in the next morning note — credibility matters more than being right every time". The guidance names where the admission goes, in the next note, which for her is the one she is writing now. It also gives the skill's reason, that credibility counts for more than a perfect record. Her note today should therefore acknowledge that yesterday's call was wrong.